Before sending a picture to a Claude model, an application can check that the model supports vision. The Claude Models API holds that information, though it files the feature under a name describing the input type: `image_input`. A small helper for the Anthropic Python SDK first rules out a `capabilities` value of `None` and then reads the flag from the model object `m`.

```python
def has_vision(m):
    if m.capabilities is None:
        return False
    return m.capabilities.image_input.supported
```